**The Four Phases of an AI-Assisted COBOL Modernization, in Order**

Anthropic's article on COBOL modernization with AI describes the work as a sequence of phases.

**Phase 1: Exploration and discovery.** AI reads the whole COBOL codebase and maps its structure. It identifies program entry points, traces execution paths through called subroutines, maps data flows between modules, and documents dependencies that span hundreds of files. Following data from input to output also lets it produce diagrams and written descriptions of processing pipelines.

**Phase 2: Risk analysis and opportunity mapping.** Once the map exists, AI can assess which components are safe to move and which need careful handling. Modules with high coupling can be riskier to modernize, while isolated components become candidates for early, independent work. Duplicated logic signals a refactoring opportunity. Accumulated technical debt is documented before it can surprise the migration.

**Phase 3: Strategic planning.** Human judgment becomes essential here, Anthropic says, because COBOL engineers understand regulatory requirements, business priorities, operational constraints and risk tolerance as AI cannot. AI proposes a priority order from the risks, dependencies and complexity it found. The team chooses what to modernize first and sets the target architecture, code standards and integration requirements.

**Phase 4: Incremental implementation.** Execution moves one component at a time, with validation at every step. AI translates COBOL logic into modern languages, creates API wrappers around legacy components that stay in place, and builds scaffolding so old and new code can run side by side during the transition. A step that fails is corrected while its scope is small, so a failure does not mean rolling back weeks of work.